**I already have scripts that call the Claude API's create endpoints. Must I learn a new config format to move to `ant apply`?**

Mostly no. With `ant apply` (`ant` CLI 1.30.0 or later), a resource file holds the request body that you would send to that kind's create endpoint. An environment is a YAML file in `environments/`, and a memory store is a YAML file in `memory_stores/`. For example, `environments/cloud.yaml`:

```yaml
name: review-env
description: Cloud container with limited networking for review sessions.
config:
  type: cloud
  networking:
    type: limited
    allow_package_managers: true
```

Skills are shaped differently. A skill is a directory with a `SKILL.md` at its root, conventionally under `skills/` (such as `skills/pr-summary/SKILL.md`), and the directory is uploaded as one bundle.